**Q: I read about the new eval and benchmark features in skill-creator, and I mostly work in Cowork while a colleague lives in Claude Code. Where does each of us get them?**

Anthropic made the skill-creator updates of March 3, 2026 available in both Claude.ai and Cowork at announcement. In either product, you get started by asking Claude to use the skill-creator. Your colleague on Claude Code has two routes: install the skill-creator plugin, or download it from Anthropic's repo. The updates help authors of Agent Skills write evals (tests that check Claude does what you expect for a given prompt), run benchmarks and keep skills working as models evolve.